**Does the Access Transparency transparency log give me a faster view of accesses than the Activity Feed does?**

Not in any meaningful way. Access Transparency events reach the Activity Feed within 2 business days of the access, and the transparency log (beta), the signed append-only record of those events, takes an event in only once it is eligible to be served. The log never reveals an event early.

You may notice a small ordering effect. Anthropic writes the log first and serves the event on the feed afterward, so an entry can sit in the log briefly before the matching event is visible on your feed. If you reconcile the two, don't flag that short gap: it is not a discrepancy.